Agentic workflows on the Claude API sometimes have no need for raw search content that Claude's code has already processed. By default the response still carries those nested `server_tool_use` blocks and their results. On `web_search_20260318` or later they can be dropped, provided that a code execution call in the same response consumed them and completed:

```json
{"type": "web_search_20260318", "name": "web_search", "response_inclusion": "excluded"}
```

The setting that does this is `response_inclusion`, switched from its default `"full"` to `"excluded"`.